The Open Targets connector for Claude exposes the GraphQL API of the Open Targets Platform in read-only form. Claude can therefore query Platform data on drug targets and disease associations through it, but cannot write to the Platform. Its coverage includes all of the sources that the Open Targets Platform documentation lists.